**How a hook configuration is organized**

*Q: I'm reading a teammate's Claude Code hooks setup, and the terms event, matcher and handler keep blurring together. Which one does what?*

A: A hook is a handler that runs automatically at a set point in Claude Code's lifecycle, and its configuration has three levels:

1. **Hook event**: the lifecycle point, such as before a tool runs or at session start.
2. **Matcher**: a filter that decides which events fire the hook.
3. **Hook handler**: the thing that runs, such as a shell command or an HTTP endpoint.

Read your teammate's setup in that order. The event tells you when, the matcher narrows down which occurrences count, and the handler tells you what gets executed.